A sports-statistics site assigns one helper agent to each of 25 teams for its season previews. The editor also wants the lead agent to get guidance from a stronger model, and the developer assumed that a team would have to lose its helper to make room.

No team has to be dropped. A Claude Managed Agents multiagent session (beta) has a limit of 25 child threads, and advisor threads are exempt from it. The advisor is a model, such as `claude-opus-5-6`, that the primary thread consults mid-turn for planning, getting unstuck or reviewing work. Each consultation runs as a platform-spawned thread named `anthropic.advisor` that terminates itself when done. It appears in the session's thread list but does not count toward the 25. Only the primary thread can consult the advisor; the team helpers, being roster agents, cannot.